In Anthropic's marketing plugin, the competitive-brief skill explains three category strategies that work within a market category that already exists. Reframing the category means changing how buyers evaluate it so that the evaluation favors your strengths. Winning the category means competing directly on recognized criteria and out-executing. Niching within the category means owning a specific segment, use case or audience. These sit beside a fourth strategy, creating a new category.